**Decision guide: getting a PDF in front of Claude**

*Is a person handling the file, or a program?* Someone using Claude.ai can upload the PDF there. A developer who wants the same capability in code uses the Claude API and passes the file in a PDF document block, a block of message content that holds the base64-encoded PDF.

*Does the PDF contain charts or graphs?* The base64 document block still fits. It works for a PDF's visual elements as well as its text, so a question about a graph and a question about a paragraph use the same method.

*Are several outputs needed from the same file?* One Claude API request can carry them all. Write a numbered prompt and assign each task a distinct XML-style tag, meaning a label in angle brackets for the answer to go inside. The Claude Cookbook PDF notebook (published August 15, 2023, with its model set to `claude-sonnet-5-5`) used `<kindergarten_abstract>`, `<moosewood_methods>` and `<homer_results>` for three tasks on one paper, and its example output returned every answer within the tag named for it.

*What does the API route need in Python?* The same notebook starts by installing the Anthropic Python SDK in a notebook cell:

```python
%pip install anthropic
```

It then creates one client instance to reuse throughout and stores the model name in a constant:

```python
from anthropic import Anthropic

client = Anthropic()
MODEL_NAME = "claude-sonnet-5-5"
```

From there, the program encodes the PDF and sends it to the model alongside the prompt.